"How do people log in, where do I see the activity, and who sends the bill?" An IT administrator at a furniture retailer asked these questions about every new service, and now a product team wanted to use Claude. The retailer already had spending commitments with Amazon Web Services (AWS).

Claude Platform on AWS, the generally available offering that lets AWS customers use the full Claude Platform through AWS, has a specific answer for each question. Customers authenticate with AWS IAM. They audit with CloudTrail. They pay on a single AWS invoice, and that payment counts toward their existing commitments. The administrator could therefore tell the product team that access, auditing, and payment for Claude would each run through AWS.